A `compliance_api_accessed` activity does not tell you that a Security posture read succeeded. For the Compliance API endpoint `GET /v1/compliance/organizations/{organization_id}/security_posture`, the activity is recorded for successful and failed requests alike. The condition is that the request passed the key, scope, and version checks and had no query parameter. This holds for a key for the parent organization and for a key for a single organization on Claude Enterprise. Treat the activity as evidence that a request got past those checks, and look at the response itself for the outcome.